A Claude Tag federated connection links Claude's agent identity to a gateway, cloud role, or authorization server, which then accepts a short-lived signed token from Claude instead of a stored credential. The connection is made in the admin console, and two kinds of people can make it: an organization Owner, or an admin who holds full Claude Tag management permission.